A junior planner reading a colleague's write-up sees allocation figures and asks what target they were measured against. The Rebalance Rationale Memo in Anthropic's Claude for Financial Advisors plugin answers in its first section, Client Objective & IPS Reference, where IPS means the client's investment policy statement.

Three things are recorded there. The first is the stated objective or risk profile, for which the template gives the example "Moderate Growth, 70/30, ±5% bands". The second is a pair of dates: when the IPS is dated and when it was last reviewed. The third is the governing reference for the memo's figures. This reference must be "named exactly as the drift analysis's Data Note labels it". The planner can therefore compare the memo with the drift analysis, which measures how far holdings have moved from target, and find the same label in both.